The inbox-manager skill is part of Anthropic's Small Business plugin, which lives in the knowledge-work-plugins GitHub repository. Its reference file `triage_rules.md` tells Claude how to sort a business owner's email into three buckets: "Needs you" for items the owner must personally act on, "Drafted" for replies awaiting approval, and "Handled" for mail that requires nothing. According to that reference, the entire value of the skill is that the first bucket, "Needs you," is short and correct.